**New here. My PR has a check titled "(observe mode) ..." from Claude. What does that mean?**

You're looking at the **Claude Approvals** check, which the Claude Approvals feature (public beta, Team and Enterprise plans) adds to the GitHub pull requests that it evaluates against your repository's policy file. Its title tells you what is still needed, for example **Waiting on human review from any person (1/2)**.

The **(observe mode)** prefix means the policy wasn't enforced at the time the check ran. In observe mode, the check shows what the policy would decide. Read the rest of the title as a preview of the requirement, and look at Claude's comment on the pull request for the reasons behind it.